A solo in-house attorney at a young landscaping software startup has no written AI policy, no past assessments and no tool list. He worries the setup of his AI governance assistant will simply stall.

It won't. The cold-start-interview skill in the ai-governance-legal plugin of Anthropic's claude-for-legal repository has an "I have nothing" path for users without seed documents, meaning the policies, assessments, contracts and inventories it normally reads. On that path the skill tells Claude to set up a baseline practice profile from what he said in the interview. The practice profile is the file other skills read, written to `~/.claude/plugins/config/claude-for-legal/ai-governance-legal/CLAUDE.md`. Claude is also told to flag every section that rests on what he said rather than on a reviewed document, and to tell him those are the sections to check hardest.